**Prompt Review: Asking Claude.ai for Slides and Speaker Notes**

A student drafts this request after uploading a group paper and connecting the Canva connector:

> Here's our paper on sleep quality and academic performance. Make a presentation.

**Missing context.** The draft says nothing about time, audience or speakers. The example prompt in Claude Academy's research-to-presentation use case states all three: "We have 12 minutes to present to a mixed audience of professors and students, with 4 presenters sharing the time."

**No analytical direction.** That example also tells Claude what to do with the research. It asks for the 3-4 most compelling findings, a narrative flow that builds from problem to insights to implications, and visual slides that simplify complex data without losing accuracy.

**Unnamed deliverables.** "A presentation" is vague. The example requests a Canva slide deck outline with clean visuals, data charts and transitions, plus a speaker notes document described in detail, down to a muted color palette and a clean sans-serif hierarchy.

**No formatting check.** Claude can make formatting errors on slides, so the request should explicitly ask it to look for mistakes. A line to add:

> Check for mistakes. Verify that no text or elements overlap, and use appropriate font sizes so the slides aren't overcrowded.

**Expectations after sending.** The revised prompt yields a first pass in which Claude quickly outlines the important sections. From there the recommended split is to keep using Claude for larger structural changes, while the student tweaks colors and smaller details personally.